**Q: morning-plant-pulse has no approval gate, so it never needs the approval-gates file, right?**

That's mistaken. The `morning-plant-pulse` skill in the Claude for Manufacturing plugin has no approval gate, but it still tells Claude to read `../../shared/approval-gates.md` when a match rests on a normalization nobody has approved. Two other files have condition-based triggers as well. Claude is told to load `reference/compute-engine.md` before building the page, because that file describes what `pulse_model.json` holds and how each part is labelled. It is also told to read `../../shared/scheduling.md` before claiming anything about the trigger, meaning whatever starts the run, which the host rather than the plugin provides.